An administrator choosing which categories of content Claude Desktop captures picks from five values: `rawApiBodies`, `toolContent`, `toolDetails`, `assistantResponses` and `userPrompts`. Several can be selected together, because the setting holds an array. A JSON configuration, delivered as a local file or through bootstrap remote configuration, puts them in `contentCapture` inside the `otlp` object:

```json
{
  "otlp": {
    "contentCapture": ["userPrompts", "toolDetails"]
  }
}
```

Deployments that use a plist or the registry set the MDM key `otlpContentCapture` instead. Claude Desktop v1.15962.0, released on 2026-06-25, introduced this key.